Script-built pages are the norm for custom hillclimb results, the HTML pages that supplement `report.html` in an eval hillclimb on a Claude app. The session that proposes changes reads no transcripts itself, so a script assembles the page from the files. The script does not protect held-out (test-split) content from leaking, though. Anything it embeds is read by that same session once it opens the page to check the result.